**We're on Google Cloud and want HTTP authentication for the MCP Registry backed by KMS. I'm already logged in with gcloud, so is creating a key all that's left?**

You also need a keyring and Application Default Credentials (ADC), which let the `mcp-publisher` tool sign. The full preparation with the gcloud CLI is:

```bash
gcloud auth login
gcloud config set project "${MY_PROJECT}"
gcloud kms keyrings create "${MY_KEYRING}" --location global
gcloud kms keys create "${MY_KEY_NAME}" --default-algorithm=ec-sign-ed25519 --purpose=asymmetric-signing --keyring="${MY_KEYRING}" --location=global
gcloud auth application-default login
```

This sets the default project, creates a keyring in the `global` location, and adds an Ed25519 asymmetric signing key. The last line is a separate step from `gcloud auth login` and enables ADC. Afterwards, `mcp-publisher login http google-kms` uses the key. The official MCP Registry is in preview.